`bedrock-runtime` on Amazon Bedrock offers on-demand compaction in beta through the InvokeModel API. On-demand compaction is the Claude feature that returns a signed conversation summary, in place of a reply, when the application sends `"compaction": {"type": "summarize"}`. Its beta is named `compact-2026-09-04`. For InvokeModel calls on `bedrock-runtime`, that value is placed in the body of the request.